Rust code calling the Claude API can let its own type define the shape of the reply, with no hand-written `output_config.format` value. The Rust SDK takes the type's schema, transforms it, sends it in that field, and deserializes Claude's JSON back into the type. The struct derives serde's `Deserialize` and schemars' `JsonSchema`, and the result is read as `response.parsed_output?`. The method that does this work is `client.messages().parse::<T>()`.

```rust
#[derive(Debug, Deserialize, JsonSchema)]
struct Review {
    product: String,
    positive: bool,
}

let params = MessageCreateParams::builder()
    .model(Model::ClaudeOpus5_6)
    .max_tokens(1024)
    .messages([MessageParam::user("Classify: The kettle works great.")])
    .build();
let response = client.messages().parse::<Review>(params).await?;
let review = response.parsed_output?;
```